Devon, a 3L, dreads being called on in class tomorrow, keeps forgetting rules he learned last month, and knows his weaker subjects need work before the bar. Three entries in the capability list of the law-student plugin, shown after the cold-start interview in Anthropic's claude-for-legal repository, match those worries. For tomorrow's class, `/law-student:cold-call-prep` predicts the professor's questions and drills them. For retention, `/law-student:flashcards` generates and drills flashcards by subject using Leitner buckets, groups that cards are promoted or demoted between across sessions. For the bar, `/law-student:bar-prep-questions` gives MBE or essay questions drawn from his weak-subject list. The interview asks what comes easy, what's hard and what he keeps not studying, and weak or avoided subjects get more drill sessions than strong ones.